**Trace ID and span ID as a deduplication key**

The trace ID and span ID together are the key for counting each Claude OpenTelemetry span once. A trace is the full record of one request through your system, and a span is one step in it. Spans can arrive more than once, for example when a delivery is retried. If your observability platform doesn't remove duplicates, apply this key yourself before summing token attributes such as `gen_ai.usage.output_tokens`.